Elena is laying out a podcast studio's remote-guest page and wants to drop each guest's video into her own grid of plain `div` elements. Before doing so, she checks whether the video tiles can stand on their own.

They cannot. In `@zoom/videosdk-react`, `VideoPlayerComponent` renders one participant's video stream, taking the participant through its `user` prop. The Zoom plugin's React Hooks reference labels `VideoPlayerContainerComponent` the required container for video players and says it must wrap all `VideoPlayerComponent` instances.

```tsx
const participants = useSessionUsers();

<VideoPlayerContainerComponent style={{ width: '100%', height: '400px' }}>
  {participants.map(participant => (
    <VideoPlayerComponent key={participant.userId} user={participant} />
  ))}
</VideoPlayerContainerComponent>
```

The same rule applies if Elena shows a single guest with `<VideoPlayerComponent user={participants[0]} />`: that lone player also goes inside the container, which she can size with a `style` prop as shown.